**I usually have three terminals and an IDE window running Claude Code. When my Google credentials expire, will all four fire the `gcpAuthRefresh` command at once?**

No. `gcpAuthRefresh` is the command that Claude Code runs to renew Google Cloud Application Default Credentials, and processes sharing the same command and credentials coordinate around it. If several of them notice the expiry together, just one runs the command while the others wait for that run.

The wait is limited: after 60 seconds with a request pending, a waiting process goes ahead and runs the command itself.

To switch the coordination off, give the environment variable `CLAUDE_CODE_DISABLE_AUTH_REFRESH_LOCK` the value `1`.